# Review comments on a team cheat sheet for Claude Code agent view

A teammate drafted these lines for an onboarding sheet:

```text
1. claude agents opens a stable dashboard of background sessions.
2. Claude launches the sessions for you in the cloud.
3. The footer always shows "← for agents".
4. The waiting count updates instantly.
5. "← 2 done" appears whenever two sessions end.
```

**Line 1.** The command is right: `claude agents` opens agent view, a single screen for dispatching background sessions and seeing which are running, which need input and which are done. "Stable" should go, because agent view is in research preview and its interface and keyboard shortcuts may change.

**Line 2.** This describes a different feature. Agent view sessions run on your own machine, and you dispatch each of them. Projects is the choice when Claude should start and track parallel cloud sessions from one conversation.

**Line 3.** In a regular `claude` session, `← for agents` lasts ten seconds from when the session opens. When background sessions are waiting on input, that position shows a count such as `← 2 agents`, capped at `← 99+ agents` once more than 99 wait. Screen reader mode hides the hint and its counts altogether.

**Line 4.** The refresh is immediate only when focus returns to the terminal. While the terminal stays focused, the count refreshes about every ten seconds. It also changes color briefly when it moves up or down, or when a background session finishes successfully.

**Line 5.** Two conditions are missing: the sessions must finish successfully, and no session may be waiting on input. The count is shown only briefly. Anyone who turns on `prefersReducedMotion` sees no `done` count and no color change.